Priya leads a small Model Context Protocol (MCP) community group that is still collecting early use cases. She has been holding a call every week because she assumed that was mandatory, and attendance is thinning out.

SEP-2149, the MCP Group Governance and Charter Template (a Final process SEP created 2025-01-15), imposes no fixed cadence on Working Groups (WGs) or Interest Groups (IGs). The group's Leads decide how often to meet, in what format and for how long, according to what the group needs now and where it stands in its lifecycle. An IG in early exploration may meet monthly or work mostly asynchronously, so Priya can drop the weekly call. A WG close to a specification release may meet weekly. As a Final SEP, it records the design as accepted, and later changes are not reflected in it.